A graduate student studying kidney development holds two single-cell datasets, the atlas her model was trained on and her own new samples. She needs them in one object while still knowing which cell came from where.

The scvi-tools skill in Anthropic's bio-research plugin handles this in Step 2 of its scArches model surgery workflow, which extends a scVI reference model with new data. Each cell gets a `dataset` label in `obs`, either "reference" or "query". The two AnnData objects are merged with scanpy's `sc.concat`, and the matrix `X` is copied into a `counts` layer:

```python
adata_ref.obs["dataset"] = "reference"
adata_query.obs["dataset"] = "query"

adata_combined = sc.concat([adata_ref, adata_query])
adata_combined.layers["counts"] = adata_combined.X.copy()
```

If she later retrains on the merged cells, the guide's retraining option uses these two pieces as `layer="counts"` and `batch_key="dataset"`.